# Worked Example: A Couriered Payment Demand

Suppose an in-house lawyer receives a letter by courier, signed by a supplier's outside law firm, headed as a settlement communication and demanding payment under a contract. The lawyer uses the litigation-legal plugin from Anthropic's claude-for-legal repository and says "we got a demand letter". That phrase is one of the cues for `/demand-received`, whose argument hint is `[path-to-incoming] [--slug=custom-slug]`.

The skill's first step has Claude extract fields from the letter. For the sender, it records the entity, the signer and, since an outside firm signed, the counsel. It notes which entity or person at the company is the recipient, and the date received alongside the date signed. Delivery is logged as courier rather than certified or email, a detail that matters for deadline calculation. Among the demand types (payment, breach/cure, cease-and-desist, preservation, settlement, other), payment describes the ask. The specific asks and their deadlines, the facts alleged, the legal basis cited and the threats are captured as well.

The heading on the letter gets separate attention. According to the skill, settlement-communication protection attaches from conduct and context, not merely from labeling. Claude is therefore told to research the protection applicable in the forum, which is FRE 408 (Federal Rule of Evidence 408) in federal court and the state equivalent otherwise. It records both the label and a first-pass read of whether the substance really is a compromise discussion.

Next, suppose the matter log `_log.yaml` shows an active matter with this supplier. That direct match is flagged as almost certainly the same matter, with a recommendation to add the letter to it, updating `related_matters` if it is a tangent. Had the matter been closed, the lawyer would decide between opening a new matter and reopening or amending the old one.